Dayo leads a small backend team at a property-management firm. They have been running their own agent loop in Java around Claude and want to try Anthropic's managed offering for agents. A colleague who works with their Bedrock integration has also asked whether the SDK has a client for Mantle. Neither appears in the version they use, 2.21.0.

Both arrived in version 2.22.0 of the Anthropic Java SDK, released on 2026-04-08. That release added API support for Claude Managed Agents (abbreviated CMA) and created a Bedrock Mantle client.

Dayo's team therefore needs 2.22.0 at minimum. A newer version is the better target for agent work, because Managed Agents support kept expanding afterward: the Memory public beta came in 2.27.0 (2026-04-23), and multiagents, outcomes, webhooks and vault validation came in 2.30.0 (2026-05-06).